For a hard concurrency bug, Kwame wants his next Claude Code background sessions to run in ultracode. He types `/effort ultracode` into agent view's dispatch input and it isn't accepted.

In that input, `/effort` sets the effort level for sessions dispatched afterward, and it takes five levels: `low`, `medium`, `high`, `xhigh`, and `max`. Typing `/effort high` and pressing `Enter` is a valid example. The command needs Claude Code v2.1.299 or later, and the choice lasts only for that agent view window.

Ultracode is selected differently. Kwame has to open agent view from his shell with a flag:

```bash
claude agents --effort ultracode
```

Opened this way, agent view starts sessions in ultracode. Agent view is in research preview, so its interface may change.